# What a Claude scheduled task can draw on when it runs

A scheduled task in the Claude apps is work that you describe once and Claude repeats on a cadence, such as a morning briefing. The feature is available on all paid plans: Pro, Max, Ultra, Team, and Enterprise. Because the work happens while you aren't watching, it helps to know in advance what each run has to work with.

**Connectors.** Connectors link Claude to apps such as Slack, Gmail, or Google Drive. When you create a task from a conversation and it runs in the cloud, it can use the connectors on your account. The exception is any tool you turned off in that conversation, which the task can't use. Someone who switches off a Gmail tool mid-chat and then asks for a daily email digest has created a task that lacks that tool.

**Context.** Every run starts fresh. The task's instructions therefore need to hold everything the job depends on, such as the channels to read, the period to cover, and the format of the result.

**Tools marked as needing a person.** A connector can mark one of its tools this way, and scheduled tasks then go on without that tool. A changelog entry dated October 22 recorded this behavior. It differs from a tool that you've set to **Always ask** or that your organization requires approval for. In those cases the task may wait for your answer, or it may finish without the tool.

**Personal Finance.** Accounts that you've linked through Personal Finance in Claude are unavailable to scheduled tasks, so a recurring job can't be built on them.